**Where does the SDK find its token, on my laptop and on Cloud Run?**

*New to Google Cloud here. I want the same Python code for Claude Models on Google Cloud (Anthropic managed) to run locally and once deployed. Do I need two login setups in my code?*

One client covers both. The SDK client gets its access token from Application Default Credentials (ADC), and any credential source that ADC supports works. For local development, log in with:

```bash
gcloud auth application-default login
```

On Google Cloud, for example on Compute Engine, GKE, or Cloud Run, the client automatically uses the service account attached to the workload. With the project and workspace ID set through environment variables, the Python code passes no credential in either place:

```python
from anthropic import AnthropicGoogleCloud

client = AnthropicGoogleCloud()
```